**`plugin_errors` decides `valid`; `plugin_warnings` does not**

`plugin_errors` in a `plugin_marketplace_validation_report` from the Claude Enterprise Plugins API holds one `{name, error, error_code}` entry per plugin that a synchronization would skip:

```json
{
  "name": "deploy-helper",
  "error": "The plugin has a top-level bin/ directory.",
  "error_code": "marketplace_sync_bin_directory_not_allowed"
}
```

`valid` is `true` when this list is empty and `marketplace.json` is well-formed. `plugin_warnings` uses the shape `{name, warnings: [{message, error_code}]}`, with codes such as `marketplace_sync_plugin_unrecognized_keys` for unknown top-level keys in `plugin.json`, and has no effect on `valid`.